**The `Switched to <fallback> because <model> is not available` message**

`Switched to <fallback> because <model> is not available` is how a Claude Code message begins when it has moved to an older model on Microsoft Foundry. It appears when your Foundry resource has no deployment for Claude Code's built-in default model, the one that unpinned aliases such as `sonnet` and `opus` resolve to. A switch is one of two possible outcomes in that situation; the other is that the request fails. Pinning model versions to deployments that exist in the resource keeps the aliases off the missing default.